"Don't let infrastructure slow down your agent build," an Anthropic article from December 2026, includes a table titled "What to request in week one" for enterprise agent projects. It has eight entries: production data access; backend access and capacity; test case schema and data intake; an MCP gateway (one authenticated endpoint in front of the MCP servers through which an agent reaches company systems); an agent runtime; an observability platform; an evaluation harness; and security and compliance requirements. Each entry gives what to ask for, who usually owns it, and what can slow it down.